"Using the Wolfram Alpha LLM API as a tool with Claude" is a Claude Cookbook recipe by Alex Albert, published on April 3, 2024. It shows, in Python with the Anthropic SDK, how to hand Claude a tool backed by Wolfram Alpha. With the tool in place, Claude can send queries to the Wolfram Alpha LLM API, get computed responses back, and draw on those responses when it answers a user's question. The recipe has four steps: setting up the environment, defining the tool, interacting with Claude, and trying sample questions.